A native Linux interface for a Zoom Video SDK app, with one panel for self video and another for remote video, a chat system and device hot-swapping, is available as a ready template. It is written with GTKmm 3.0, renders video with SDL2 and Cairo, and integrates ALSA audio. Five packages are installed first, and the built program starts as `./SkeletonDemo`. The video-sdk/linux skill in the partner-built Zoom plugin identifies it as videosdk-linux-gtk-quickstart.

```bash
# Prerequisites
sudo apt install -y libgtkmm-3.0-dev libsdl2-dev libasound2-dev libcurl4-openssl-dev cmake

# Build
cd videosdk-linux-gtk-quickstart/src
mkdir build && cd build
cmake .. && make

# Run
cd ../bin && ./SkeletonDemo
```